`outcome_evaluations` is a field on a Claude Managed Agents (beta) session that lists each outcome's ID and result. An outcome is a task with a grading rubric, sent as a `user.define_outcome` event and scored by a separate grader. A client that polls the session reads this field to check status. The alternative is the session event stream, where `span.outcome_evaluation_end` appears each time the grader finishes scoring one iteration. Either method works for checking status, so a client can choose between polling and listening.